**`bundles.targets.list` for Claude Tag (Anthropic TypeScript SDK, beta)**

`client.beta.organization.claudeTag.bundles.targets.list` returns the targets of a Claude Tag bundle as a `BetaClaudeTagBundleTargetsPageCursor`. Call it with `bundleID` to identify the bundle, followed by an object of parameters. It is a beta method, and the HTTP request it maps to is GET /v1/organizations/claude_tag/bundles/{bundle_id}/targets.

```ts
// GET /v1/organizations/claude_tag/bundles/{bundle_id}/targets
// -> BetaClaudeTagBundleTargetsPageCursor
client.beta.organization.claudeTag.bundles.targets.list(bundleID, { ...params })
```